**Why server tools can be billed twice on a fallback credit retry**

Server tools can run and be charged a second time when a refused Claude request is retried with a fallback credit token (beta). One cause is a token that must continue the refused response being sent with a retry that leaves the partial output out. The mode that serves such a retry, repeating the tool runs and their charges, is `best_effort`. The same retry is rejected with a 400 error under the other redemption mode, `strict`.